Callbacks that are required but that a simple bot does nothing with can be given empty bodies, which is the approach of the Zoom plugin's session-join example for the Zoom Video SDK on Linux. It does so for canvas subscription failures, network status, multi-camera, SSL certificate, proxy, camera control, phone invite, live transcription, command channel, chat, cloud recording, live streaming and sharing callbacks. They appear under the comment "Minimal stubs for required callbacks" in `BotDelegate`, its `IZoomVideoSDKDelegate` subclass.

```cpp
virtual void onLiveStreamStatusChanged(IZoomVideoSDKLiveStreamHelper*,
                                      ZoomVideoSDKLiveStreamStatus) override {}
virtual void onVideoCanvasSubscribeFail(ZoomVideoSDKSubscribeFailReason, IZoomVideoSDKUser*, void*) override {}
```